**Comparison: acting before inference, reading afterward, and tracing a request**

Three Claude Platform features released in August 2026 give an organization control or visibility at different moments.

*Before the model runs.* Inference hooks entered beta for Claude Enterprise organizations on August 5, 2026. The organization points Claude at its own AI security server. Every governed prompt in claude.ai, Cowork, or Claude Code then waits until that server answers allow or deny. The requests are signed, the organization configures failure handling, and the compliance Activity Feed records each denial.

*Reading what was said.* The Compliance API returns session transcripts, and its paths differ by where the session lived. Both groups take the existing Compliance Access Key with the `read:compliance_user_data` scope, and both launched in beta for Claude Enterprise organizations.

Cowork sessions started on claude.ai web or mobile, added August 3, 2026:

```
GET /v1/compliance/apps/sessions/remote
GET /v1/compliance/apps/sessions/remote/{session_id}/messages
```

Cowork and Claude Code sessions running on users' machines, added August 11, 2026:

```
GET /v1/compliance/apps/sessions/local
GET /v1/compliance/apps/sessions/local/{session_id}
GET /v1/compliance/apps/sessions/local/{session_id}/messages
```

In each group the shortest path lists sessions and the `/messages` path returns one transcript. The middle path in the local group returns a single session's metadata. On August 26, 2026, the session endpoints left beta for Cowork and Claude Code sessions.

*On a Claude API response.* A developer who wants to know which workspace a call was attributed to reads the `anthropic-workspace-id` response header, added August 11, 2026. Its value starts with `wrkspc_` and identifies the workspace that the API key or access token resolved to, and the organization's default workspace is reported the same way.